Hamid, an amateur gardener, has a photo of a tomato leaf covered in brown spots. He has been typing long descriptions of the spots into Claude, assuming that an assistant that can't create pictures can't look at them either.

Creating and viewing are separate abilities. Claude doesn't generate photos or illustrations the way image-generation tools do, yet it can view and analyze images that a user uploads.

Hamid can skip the written description, upload the leaf photo to his conversation with Claude, and ask what it shows. The Claude Help Center article "Uploading files to Claude" has more on uploads. If he later wants an illustration of a healthy tomato plant, that request belongs with an image-generation tool.